`[2:]` and `isinstance` are the two filters applied to chat history in the Python Streamlit app of Anthropic's Claude customer support example. The slice on `st.session_state.messages` skips the first two entries, which are the task instructions and the `"Understood"` acknowledgment. The type check passes only string content, so tool use blocks are ignored. Each remaining message is rendered as Markdown inside a chat message for its role.

```python
for message in st.session_state.messages[2:]:
    # ignore tool use blocks
    if isinstance(message["content"], str):
        with st.chat_message(message["role"]):
            st.markdown(message["content"])
```